Before launching a quiz generator for a driving school, the developer wants one log line per agent run that records which run it is and what spending cap it really received.

The object returned when a Claude Managed Agents (beta) session is created carries both. A session's `budget` is a ceiling on its cost at public list rates, and the Python SDK exposes it on the result:

```python
session = client.beta.sessions.create(
    agent=agent.id,
    environment_id=environment.id,
    budget={
        "type": "limit",
        "max_list_cost": {"amount": "125", "currency": "USD"},
    },
)
print(session.id, session.budget.max_list_cost.amount)  # sesn_01... 125
```

The first value is the session ID, such as `sesn_01...`. The second is the cap in US cents, so `125` means $1.25 and not $125; labeling the log column "cents" avoids that misreading. On Amazon Bedrock, expect most session samples to need changes.